`network_mode: "service:mcp-proxy"` is one half of the fix for a cloudflared service that has no local target in a Claude Platform MCP tunnel stack (research preview). The other half is the flag `--url http://localhost:8080`, and both belong on the cloudflared service. You need them when callers get HTTP 500 and cloudflared, the component that connects out to the tunnel edge, logs `No ingress rules were defined`.